**`CLAUDE_CODE_EXPERIMENTAL_CODE_MODE`**

`CLAUDE_CODE_EXPERIMENTAL_CODE_MODE` controls Code Mode, an experimental Claude Code feature that has version and account requirements. The value `1` starts sessions in Code Mode. The value `0` keeps Code Mode off, and when `0` is set in managed settings it blocks the feature for an organization. Not every settings file counts for this variable.

```bash
export CLAUDE_CODE_EXPERIMENTAL_CODE_MODE=1
claude
```